**root-cause-capa: redaction must not soften the finding**

The root-cause-capa skill in Anthropic's Claude for Manufacturing plugin says that the redaction pass, which prepares an internal 8D problem-solving report for a customer, must not soften the finding. Redaction only removes information the customer should not have. The skill's example is that it does not turn "the process was out of control from 08:20" into "a process variation was observed", since the second sentence is a different claim and is not true.